**Q: What details should go in a support ticket about errors from Claude on the `bedrock-mantle` endpoint, and who receives it?**

Send it to AWS Support or your AWS account team. They provide support for Claude in Amazon Bedrock, the service that runs Claude's Messages API on AWS-managed infrastructure through `bedrock-mantle`.

Include two identifiers: your AWS account ID, and the `request-id` from any failed API responses. It helps to record `request-id` whenever a call fails, so that the values are ready when you open the ticket. AWS Support is also the contact for adjusting requests-per-minute (RPM) limits, which AWS enforces on the Bedrock side.